On Amazon Bedrock, Google Cloud's Agent Platform, and Microsoft Foundry, Claude Code releases older than v2.1.268 rebuilt the system prompt for each request rather than keeping the one from the conversation's start. The same was true of any other session that doesn't fetch feature flags. A user on one of those versions could not change this from the command line, since the flag meant to govern prompt reuse, `--system-prompt-snapshot`, had no effect there.